Speakers at a developer conference submit slide decks as PDF files, and the event app should produce a short abstract for each talk. The app's author has been pasting extracted text into prompts and losing the diagrams.

The Messages API accepts a whole PDF in a `document` content block, an item in a message's `content` list whose `source` says where the file comes from. Three kinds of source exist: a URL, base64-encoded data, or a `file_id` from the Files API. The first two look like this in Python:

```python
{"type": "document", "source": {"type": "url", "url": deck_url}}

{"type": "document", "source": {
    "type": "base64",
    "media_type": "application/pdf",
    "data": pdf_data,
}}
```

The platform determines which kinds are usable; Amazon Bedrock, for example, takes base64 sources only. Among the available kinds, the author chooses by where the PDF is, how large it is, and how often it's used.